**`delta` in an Agent Skill's `benchmark.json`**

`delta` is the object in `benchmark.json`, the summary file of an Agent Skill eval iteration, that holds the differences between the `with_skill` and `without_skill` results.

```json
"delta": {
  "pass_rate": 0.50,
  "time_seconds": 13.0,
  "tokens": 1700
}
```

It tells you what the skill costs (more time, more tokens) and what it buys (a higher pass rate). Adding 13 seconds for a 50-percentage-point improvement in pass rate is probably worth it. Doubling token usage for a 2-point improvement might not be.